# Plan review: deploying Claude in Chrome to Edge on Windows for Claude Desktop on 3P

An IT team, managed from the Enterprise Admin Console, drafted this plan for Claude in Chrome, Anthropic's browser extension, with Claude Desktop on third-party (3P). Review comments follow each line.

> 1. Staff use Microsoft Edge on Windows, so they must switch to Chrome.

No switch is needed. The extension installs from the Chrome Web Store in either Google Chrome or Microsoft Edge, on macOS or Windows. Admins can also deploy it with Chrome's management policies.

> 2. Keep Microsoft's security baseline for Edge unchanged.

This blocks the feature. The baseline disables `NativeMessagingUserLevelHosts`, and Claude Desktop on Windows reaches the extension through a native messaging host registered per user. With the policy disabled, Edge ignores the host and Claude can't use the browser. Enable the policy, and record that Edge may then use other programs' per-user hosts as well.

> 3. Claude always asks before using a site, so no settings are required.

That holds only outside **Auto mode** and bypass permissions mode. In Claude Desktop 19.28495.1 or later, an **Auto mode** task uses most sites without the approval question, just as a Code session does. What every mode guarantees is narrower: a question before each action on sites Anthropic rates as high-risk, and no access to sites you block.

> 4. If prompts disappear, turn off **Allow Auto mode**.

This is incomplete. To keep the question for every site, also turn on **Disable bypass permissions mode**. Both are on the **Capabilities** page, and any permission policy that sets them needs the same edits. The plan should state the trade-off: the safety classifier no longer reviews Claude's actions on a site.